**I thought the SSH host's "unattended" limit was an idle timer. If I walk away from my desk with Claude Desktop open, will it stop my session?**

The limit measures time without a connection, not time without a person. On a Linux host with an unattended time limit for Claude Desktop SSH remote sessions, the count doesn't run while Claude Desktop is connected, even if nobody is at the device.

Disconnected periods don't add up, either. Each reconnection, such as when the device wakes from sleep, starts the count over. The Claude Code engines on the host are ended only when one stretch with no connection reaches the limit. This host-set limit applies with Claude Desktop 6.6395.0 or later on each connecting device.